An organization admin who wants tools to list and answer Safety Cases on Claude Platform has no narrow scope to pick. Access to the beta Safety Cases API, part of the Compliance API, arrives with every Console Admin API key that is created while the API is available to the organization. Whoever holds one can also do everything else such a key permits, workspace management included. Few people should be able to make or keep these keys, and any that are unnecessary should be deleted.